**Troubleshooting: data seems to be missing from a Claude Agent SDK session store**

This entry applies to applications that mirror Claude Agent SDK transcripts to their own backend through a `SessionStore` adapter. Function names and code are from the TypeScript SDK.

**Symptom: `getSessionMessages` returns far fewer messages than the store holds.**
This is expected after auto-compaction, which replaces earlier turns with a summary. `getSessionMessages({ sessionStore })` returns the linked chain that the agent would see on resume, so 503 raw entries in the store may come back as 18 messages. To read everything, including pre-compaction turns and metadata entries, call the adapter's `load` method yourself:

```typescript
const raw = await store.load({ projectKey, sessionId });
```

**Symptom: a resumed session has its main transcript but no subagent files.**
On resume, the SDK calls the adapter's optional `listSubkeys` method to restore subagent files. An adapter that omits it gets only the main transcript materialized. Implement `listSubkeys` in the adapter.

**Symptom: the run finished normally, yet the raw entries have a gap.**
A batch may have been dropped. When `append()` still fails after its retries, the SDK logs the error, discards that batch, and lets the query continue. The agent is not interrupted, because the Claude Code subprocess writes to local disk before the SDK forwards anything to the store. The SDK reports the drop by emitting `{ type: "system", subtype: "mirror_error" }` into the iterator. Check each message for it:

```typescript
if (message.type === "system" && message.subtype === "mirror_error") {
  console.error("session store dropped a batch");
}
```